**Q: What does Claude read before it first talks to Fusion in `design-space-explore`?**

It loads `reference/cad-adapter.md`, at Step 1. In the Claude for Manufacturing plugin, that reference file describes the CAD backend behind the skill's interface and the connector behaviors to read before making the first call. The only backend is Autodesk Fusion on the desktop, with the document open. The skill also points to `reference/cad-adapter.md` for one known failure: when the connector replays an earlier script, so that geometry nobody asked for appears or read-only calls fail with "cannot modify." In that case Claude stops and asks the user to restart Fusion.